A channel recommendation in a brief from Anthropic's Marketing plugin comes with its reasoning and its demands attached. Each recommended channel gets a statement of why it suits the audience and objective, suggestions for content formats, and an effort estimate on a three-level scale of low, medium, or high. If a budget was supplied, a budget allocation suggestion is added. These requirements for the brief's Channel Strategy part are set by the campaign-plan skill.